The matter-workspace skill in Anthropic's ai-governance-legal plugin (claude-for-legal repository) begins by reading the `## Matter workspaces` section of the practice-level CLAUDE.md. If `Enabled` is `✗`, the skill does not run. It tells Claude not to raise an error, since the disabled state is the expected one for in-house users with one client. Claude is instead to explain that workspaces are off and, for a user who actually works across multiple clients, to suggest re-running `/ai-governance-legal:cold-start-interview --redo` and selecting a private-practice setting.